An interior designer, Sofia, keeps her client notes in Notion and her marketing in Canva, and she asks what Claude would need in order to deliver reports to either one. The brand-style skill in Anthropic's Small Business plugin, which sets how outputs are delivered, treats the two a little differently. Notion output needs the Notion connector, the link between Claude and her workspace, and Claude is to ask where in the workspace the pages should land. Canva output needs the Canva connector. If it is connected, the skill has Claude run `list-brand-kits` and ask once which brand kit to apply, with none being a valid answer. If Canva isn't connected, the brand kit question waits, and the first skill that delivers to Canva asks it instead.